**I'd like to process Claude's response while it's still being generated instead of waiting for the end. What's the low-level way in the TypeScript SDK, and is it WebSockets?**

The transport is Server-Sent Events (SSE), not WebSockets. In the Anthropic TypeScript SDK, add `stream: true` to an ordinary `client.messages.create` call, await it, and consume the result with `for await`:

```typescript
const client = new Anthropic();

const stream = await client.messages.create({
  max_tokens: 1024,
  messages: [{ role: "user", content: "Hello, Claude" }],
  model: "claude-opus-5-6",
  stream: true
});
for await (const messageStreamEvent of stream) {
  console.log(messageStreamEvent.type);
}
```

With that flag set, what comes back is an async iterable of stream events rather than a finished message. Every event has a `type` field, which this loop prints and which your code can inspect to decide how to handle the event.